# Worked example: Cross Account Access for Zoom BYOS

A developer is connecting an Amazon S3 bucket to Zoom Video SDK's Bring Your Own Storage (BYOS), which writes cloud recordings directly to that bucket. BYOS accepts either an AWS Access Key, the simpler method, in which Zoom encrypts the Access Key ID and Access Secret Key entered, or Cross Account Access, the more secure method, built on an IAM role. The developer chooses the role and follows the BYOS guide in the Zoom plugin for Claude.

First comes the role ARN, entered in Zoom as `arn:aws:iam::YOUR_AWS_ACCOUNT_ID:role/ZoomArchivingRole`. The developer copies the Zoom Account ID from the help text under the ARN field; the Get Account Settings API also provides it.

Next is the IAM policy. One statement covers the bucket itself and the other covers the objects inside it:

```json
{
  "Version": "2012-10-17",
  "Statement": [
    {
      "Sid": "S3BucketList",
      "Effect": "Allow",
      "Action": [
        "s3:ListBucket",
        "s3:GetBucketLocation"
      ],
      "Resource": "arn:aws:s3:::your_bucket_name"
    },
    {
      "Sid": "S3ObjectAccess",
      "Effect": "Allow",
      "Action": [
        "s3:GetObject",
        "s3:PutObject",
        "s3:DeleteObject"
      ],
      "Resource": "arn:aws:s3:::your_bucket_name/*"
    }
  ]
}
```

Last is the trust relationship, which says who may assume the role. The principal is Zoom's ARN, and the condition requires the external ID to equal the developer's Zoom account ID:

```json
{
  "Version": "2012-10-17",
  "Statement": [
    {
      "Effect": "Allow",
      "Principal": {
        "AWS": "Zoom_ARN"
      },
      "Action": "sts:AssumeRole",
      "Condition": {
        "StringEquals": {
          "sts:ExternalId": "YOUR_ZOOM_ACCOUNT_ID"
        }
      }
    }
  ]
}
```

The account ID copied earlier replaces `YOUR_ZOOM_ACCOUNT_ID`.